**C# dev here. If I update only my orchestrating agent's description, do the versions in its `PredefinedAgents` list get refreshed?**

They don't, because that update doesn't include the list. In Claude Managed Agents (beta), the versions referenced in `predefined_agents` (spelled `PredefinedAgents` in C# and Go, `predefinedAgents` in Java and PHP) are set on two occasions: when the agent holding the list is created, and whenever an update to that agent includes the list. A description-only update is neither, so the references stay as they were.

To refresh them, send the list as part of an update, under `Subagents` or `Workflows` in the `Multiagent` block. Any entry without `Version` is set to the listed agent's latest version at that moment.